# Screen by screen: what Submit for review does

This walkthrough follows an OAuth app for Sign in with Claude, a Beta Service, through the standard submission in the Claude Console.

**Before the first click.** The Console won't let you publish while any of the app's tabs has unsaved changes, so save them. It also can't send a review from any workspace other than your organization's default workspace, so switch to that one.

**The first click.** On the app's page, click **Submit for review**. A dialog box opens, and it may show up to three items:

| If you see | Do this |
| --- | --- |
| **Prove your domain** | Add the TXT record that it gives you where you manage your domain's DNS, and click **Check**. Click **Continue** when the domain reads **Proven**. |
| **Include your connectors** | This submits connectors with the app's review. Read the rules for that before you select any. |
| A checkbox to accept terms | Select it. |

**The second click.** Click **Submit for review** in the dialog box. This click sends the app.

**The wait.** Unless Anthropic approves the app at once, its status becomes **In review**. Test users, the people listed under **Test users** on the **Settings** tab, can keep signing in. Anthropic usually sends the result by email to the person who published the app.

**The result.** There are two outcomes. **Active** means that any Claude user can sign in. **Not approved** means that sign-in stays with test users, and the way to ask for another review is to contact Anthropic support.

One case can't use this flow: if your default workspace is in the EU, the Console can't send an app for review, and you contact Anthropic support instead.